The Zoom plugin's "User Management (Create/List/Update)" doc, part of the plugin's rest-api skill in Anthropic's knowledge-work-plugins repository, lists creating a user among its common tasks and attaches a condition to it. Its wording is "custCreate / SSO users vary by account settings". In other words, creating Zoom users through the REST API with custCreate, or as single sign-on (SSO) users, depends on how the Zoom account is configured.